**How far back does Opus support for adaptive thinking go on Anthropic-hosted Foundry and Google-managed Google Cloud?**

It reaches back to Claude Opus 4.6. Through the Messages API, Microsoft Foundry (hosted on Anthropic) and Claude Models on Google Cloud (Google managed) each support adaptive thinking on six Opus models: Claude Opus 5.6, Claude Opus 5.5, Claude Opus 5, Claude Opus 4.8, Claude Opus 4.7, and Claude Opus 4.6.

With adaptive thinking, Claude determines per request whether to think and for how long, and you set no token budget. Where it is off by default, turn it on with this field in the request:

```json
{
  "thinking": {"type": "adaptive"}
}
```